**Seeing what an EFS approval includes**

Approval for Enterprise Frontier Safeguards (EFS) is broken down into four parts on Claude Platform: `data_retention_exemption`, `cmek`, `storage`, and `human_review_exemption`. Every part reports its own `status`, limited to `active` or `inactive`. One entry of an approved profile, for example, reads `"cmek": { "status": "active" }`. A platform that offers EFS finds this breakdown by retrieving the customer's user profile and opening the `features` field of `programs.efs`.